**Worked example: a vault and one credential in the Claude API beta**

A developer wants to keep an MCP OAuth credential in a vault and validate it. In the Claude API beta, credentials are nested under vaults, so every credential path begins with `/v1/vaults/{vault_id}`. The braces stand for real IDs, and only methods and paths are shown here.

First she looks at the existing vaults, then creates a new one and retrieves it.

```
GET  /v1/vaults
POST /v1/vaults
GET  /v1/vaults/{vault_id}
```

Next she creates the credential inside that vault and lists the vault's credentials. Both calls use the same path with different methods.

```
POST /v1/vaults/{vault_id}/credentials
GET  /v1/vaults/{vault_id}/credentials
```

To check it, she calls the endpoint named Validate an MCP OAuth Credential, which is a `POST` to the credential's `mcp_oauth_validate` subpath.

```
POST /v1/vaults/{vault_id}/credentials/{credential_id}/mcp_oauth_validate
```

Later she retrieves the credential with `GET` and updates it with `POST`, both on the path ending in its ID. Updating the vault follows the same pattern.

```
GET  /v1/vaults/{vault_id}/credentials/{credential_id}
POST /v1/vaults/{vault_id}/credentials/{credential_id}
POST /v1/vaults/{vault_id}
```

When she has finished with them, the API offers an archive call and a delete call at each level. The first two lines apply to the credential and the last two to the vault.

```
POST   /v1/vaults/{vault_id}/credentials/{credential_id}/archive
DELETE /v1/vaults/{vault_id}/credentials/{credential_id}
POST   /v1/vaults/{vault_id}/archive
DELETE /v1/vaults/{vault_id}
```